# Worked example: one issue reference, five repositories

Claude Code makes issue mentions of the form `owner/repo#123` clickable in interactive sessions, in terminals that support hyperlinks. This example follows a single reference through several checkouts to show how the destination changes.

In each session, Claude writes the same sentence in ordinary prose: "This looks related to acme/parser#88." The only thing that differs is the host of the git remote for the repository you have open.

| Host of your git remote | What `acme/parser#88` does |
| :- | :- |
| github.com | Opens `https://github.com/acme/parser/issues/88` |
| A GitHub Enterprise host, `github.example.com` | Opens `https://github.example.com/acme/parser/issues/88` |
| gitlab.com | Opens `https://gitlab.com/acme/parser/-/issues/88` |
| codeberg.org | Stays plain text |
| bitbucket.org | Stays plain text |

The two GitHub rows share one template, `https://<host>/owner/repo/issues/123`, with your host filled in. The gitlab.com row uses `https://gitlab.com/owner/repo/-/issues/123`, which has an extra `/-/` segment before `issues`. The last two rows produce no link at all, and a remote on gitea.com behaves the same way as bitbucket.org and codeberg.org.

Now suppose that `acme/parser` is actually hosted on github.com while you are working in a gitlab.com checkout. Clicking the reference still takes you to `https://gitlab.com/acme/parser/-/issues/88`. Claude Code chooses the host from the repository it identifies through your git remote, and it does not use the host of the repository that the reference names. When Claude cites a project that lives on a different host from yours, the link points at your host.